**Q: I saw something called Ploy while browsing the Claude marketplace. What is it?**

Ploy is an AI marketing platform, and it appears in the Claude marketplace as a plugin that you add to Claude. Its listing describes it as a platform that "turns your website into a growth engine" and runs under the tagline "Make your website self-optimizing. Grow revenue." Those are the listing's own words about the product. Ploy's subject is marketing through your website: the listing presents it as a way to build and improve a site, grow traffic, and turn more visitors into customers from inside Claude.